**Designing a tool that Claude will call from code**

*My tools return friendly prose paragraphs, which worked well so far. Should I change anything before enabling programmatic tool calling on the Claude API?*

Yes, because the consumer is now a script. With programmatic tool calling (code execution tool version `code_execution_20260120` or later), Claude writes code in a container that calls your tool and deserializes what comes back, as in this Python line:

```python
file_info = json.loads(await get_file_info({"path": path}))
```

Three changes help. Describe the output format in detail in the tool description, covering the JSON structure and field types. Return structured, machine-readable data such as JSON, which suits programmatic processing best. Finally, send back only the data that's needed, which keeps processing overhead low.